How could an application tell that Claude Fable 5 had turned a request down, and did it pay for the attempt? As launched on June 9, 2026, the model charged nothing for a request refused ahead of any generated output. Refusals came from safety classifiers, which examined requests and kept running during response generation. The signal to check in the Messages API response was `stop_reason: "refusal"`.